**Q: Porting the Claude Cookbook latency multi-agent notebook to my own workload. What do I keep and what do I replace?**

Keep the four timing pieces of the Python notebook "Multi-agent teams under latency pressure and budgets": `TeamClock`, `clock_line`, `stamp_elapsed` and `TIME_MATTERS` (the one-sentence latency pressure text). Bring your own tools, system prompts and questions. The swap points are `TASK_TOOLS`, `make_task_handlers`, the two system prompts (`LEAD_SYSTEM` and `HELPER_SYSTEM`) and your question. This is how they reach the lead agent:

```python
task_handlers = make_task_handlers(hub)
answer = await run_agent(
    hub,
    clock,
    "lead",
    system=LEAD_SYSTEM,
    task=question + time_matters,
    tools=[*TASK_TOOLS, CREATE_SUBAGENTS, SEND_MESSAGE, WAIT_FOR_MESSAGE],
    dispatch={**task_handlers, "create_subagents": create_subagents},
    show_clock=show_clock,
)
```

The notebook has no task built in. It defaults to `claude-fable-5-1`, so expect the effect to vary if you change `COOKBOOK_MODEL`; Claude Opus 5 and earlier are not fully tested.